One nightly script at a furniture-repair marketplace does three things on Claude Managed Agents: it starts a memory cleanup, inspects the rebuilt memory, and opens a test conversation with it. The developer hoped a single hard-coded beta header value would cover every request.

It won't, because the three steps are three kinds of call. The cleanup is a dream (research preview), a job that reads a memory store and past sessions and writes a reorganized store.

| Kind of call | Beta header |
| --- | --- |
| Dream endpoints | `dreaming-2026-04-21` |
| Session calls | `managed-agents-2026-04-01` |
| Memory store calls | `agent-memory-2026-07-22` |

The `managed-agents-2026-04-01` header alone doesn't grant access to dreams. A hand-written client has to match header to call type, whereas the SDK sets the right one each time. In Python, `client.beta.dreams.create` and `client.beta.sessions.create` need no manual header handling.